An internal tool at a logistics firm skips the SDK's typed methods in a few places and sends hand-built payloads through the Anthropic client's generic HTTP methods. Some payloads are encoded before sending. The engineer planning the move from `anthropic` Python SDK 0.x to 1.x wonders whether those calls are involved.

They are involved when the value is raw `bytes`. Passing bytes as `body=` to `client.get`, `client.post`, `client.put`, `client.patch` or `client.delete` is a pattern affected by the upgrade. The bytes can take three forms: a `b"..."` literal, the result of `.encode()`, or a variable that holds bytes.

```bash
rg -n -F "body=" src/
```

Literals and inline `.encode()` calls are visible in the results. For a variable, she traces where it was assigned. Calls on the Anthropic client with bytes values join her edit list, while `body=` arguments for other services are left alone.